Something feels off to Priyanka, who runs a hospital-equipment firm's internal tools team. Her repository used to be checked so that code stayed in line with its specification, and lately she has seen no sign of that happening. She suspects the checks have quietly stopped.

Her team uses SpecSheriff, a plugin from the Claude marketplace for spec-anchored development, and the skill that fits is spec-doctor. One case its listing gives for using it is exactly hers: "when the user suspects that the SpecSheriff tools no longer check the repository." The skill does two things. It checks the repository's setup for SpecSheriff, and it goes over the repository's instruction files for agents together with the user. Priyanka should expect to take part in that second step, since spec-doctor reviews those files with her.